**Full permission list for the Developer role in Claude Console?**

A Developer in the Claude Console can:

- use the playground and Claude Code
- manage API keys and webhook endpoints
- view usage and cost data
- manage vaults and credentials
- view session traces
- download files
- view MCP tunnels

A few things belong to other roles. Creating MCP tunnels, managing users and their role assignments, and sending events to active (non-archived) sessions are Admin permissions. Managing billing details is a Billing permission, which Admins also have because they can perform all actions available to the Billing role.